# Rollout plan: network rules for a mixed Claude Desktop fleet

Claude Desktop v20.3155.1 (2026-12-24) changed two managed network settings. A fleet that still includes older versions needs an order of operations.

**Stage 1: know how old clients read the new list.** In `allowedEgressHosts`, earlier versions ignore object entries as well as `$packageManagers` (GitHub and common package sites). Given only such entries, they can reach no host. When claude.ai's admin settings supply the list, those versions treat it as unset, and so does Claude Code in a terminal.

**Stage 2: check the gateway.** In a Claude apps gateway's `gateway.yaml`, these entries must not appear under the older key name `coworkEgressAllowedHosts`, or the gateway won't start.

**Stage 3: write scoped entries.** An object needs `host` plus one or more limits: `surfaces` (`claude`, `code`) or `tools` (`WebFetch`). A list of objects alone leaves the rest unset. Adding `"none.invalid"` keeps the rest blocked, as an empty list does.

**Stage 4: add hosts as needed.** On v20.3155.1 and later, an added host takes effect with no app restart.

**Stage 5: review the browser policy.** Under `block`, `builtinBrowserDefaultDomainPolicy` was changed in v20.3155.1 to govern which sites Claude opens and which frames a page loads, and not a page's images, styles and scripts. Version 20.12914.0 (2026-12-31) revised this again: where `allowedEgressHosts` lists hosts, pages of sites in `builtinBrowserAllowedDomains` load pictures, files and frames only from allowed addresses.